`setting_sources` is an option of `ClaudeAgentOptions` in the Python Claude Agent SDK. Passing an empty list makes the run self-contained, meaning that it loads neither user settings nor project settings.

```python
from claude_agent_sdk import ClaudeAgentOptions

opts = ClaudeAgentOptions(setting_sources=[])
```

The Claude Cookbook session browser tutorial sets it this way for the short demo conversations that it creates.